An agent that Tomás wrote with the Claude Agent SDK keeps following house rules that appear nowhere in his code. He maintains a game studio's build tools, and he wants a list of places to check before he spends an afternoon debugging.

His `query()` call omits `settingSources`, the option that selects which filesystem settings the SDK loads. With the option left out, the SDK reads settings from disk, and these include:

- `~/.claude/settings.json`
- `.claude/settings.json`
- `.claude/settings.local.json`
- CLAUDE.md files
- custom commands

Together they belong to the user, project, and local settings that the Claude Code CLI also loads. Tomás opens each one in turn and finds the house rules in a CLAUDE.md file that a teammate added to the project last month.